The `mount_path` of a file resource in Claude Managed Agents (beta) should be absolute, meaning that it starts with `/`. A CSV file is therefore mounted with `/data.csv` and not with `data.csv`, as this Python entry shows:

```python
{"type": "file", "file_id": "file_abc123", "mount_path": "/data.csv"}
```

Although written as absolute, the value is still rooted under the session's uploads directory, giving `/mnt/session/uploads/data.csv` in the sandbox.